**I already wrote a URL policy, so it's fine if the agent's browser profile stays logged in to whatever I normally use, yes?**

No, the profile is a separate requirement. With the browser toolset in Anthropic's Python and TypeScript SDKs (beta), two things should be done before a driver runs against anything but a throwaway browser. You've covered one, the URL policy, without which the SDK checks no URL. The other is the profile: it shouldn't be signed in to any account whose data or actions you wouldn't hand to Claude. Go through each account with both questions, what it holds and what it can do, and give the driver a profile with no session for any account that fails either one.